**`linked_organization_billing_unavailable` in streams**

`linked_organization_billing_unavailable` is an error code in Claude Platform OAuth linked billing (beta), the feature that lets an app bill Claude API requests to a customer's linked Claude organization. It can reach your app by two routes. One is the usual refusal with an HTTP error status. The other is inside a streamed reply. An app that streams therefore has to look for this code while it reads the stream, in addition to checking the response status.